**Who documents enrollment for Enterprise Frontier Safeguards on Agent Platform, Google or Anthropic?**

Google publishes it. Both the enrollment steps and the supported models for Enterprise Frontier Safeguards (EFS, in beta) on Google Cloud's Agent Platform are in Google's EFS documentation:

https://docs.cloud.google.com/gemini-enterprise-agent-platform/models/partner-models/claude/enterprise-frontier-safeguards

Anthropic still has a part in setup. You contact your Anthropic account team for access and for the setup guide, or the Anthropic sales team if you have no account team. EFS covers only the endpoints and models that this setup guide lists.